Teaching students to use Microsoft Word or Google Docs once became essential, and one education CEO uses that history as an analogy when speaking to institutions. His argument, quoted in Anthropic's case study, is that students now have to master AI the way earlier generations learned word processing: "AI is that next essential skill." The speaker is Esan Durrani, CEO and co-founder of StudyFetch.